Choosing what happens after an AI impact assessment is left to the lawyer, who selects from a decision tree of options that Claude presents at the end. Claude adapts the tree to the assessment it has just written, starting from five defaults (draft the X, escalate, get more facts, watch and wait, something else) laid out under `## Outputs` in the plugin's CLAUDE.md. This closing step belongs to the aia-generation skill in the ai-governance-legal plugin of Anthropic's claude-for-legal repository.